Reclaim.ai appears in the Claude marketplace under the tagline "Advanced scheduling for personal and work calendars." Its listing describes it as bringing intelligent time management directly into Claude. The stated aim is to help a user do three things with a schedule: plan it, protect it and optimize it. Both personal calendars and work calendars fall within the scope that the tagline names.